Highlighting the speaker in a custom Zoom meeting UI means reading an array of `{ userId, userName }` objects, while adding a new participant to a list means reading `data.userId` and `data.userName` directly. The partner-built Zoom plugin in anthropics/knowledge-work-plugins describes both shapes in the comments of its Pattern 3 example. The direct fields belong to the Meeting SDK event `onUserJoin`, and the array form belongs to `onActiveSpeaker`.

```javascript
ZoomMtg.inMeetingServiceListener('onActiveSpeaker', (data) => {
  console.log('🎤 Active speaker:', data);
  // data: [{ userId, userName }]
  // Update UI: highlight speaker
});
```